A data platform architect is sketching the parts of an AI question-answering system on a whiteboard. For each part, his director asks which kind of mistake it is supposed to prevent.

Anthropic organizes its own system that way. Its June 3, 2026 article on self-service data analytics with Claude describes an agentic data stack in which each layer exists primarily to attack one or more failure modes. Against entity ambiguity, where many fields could plausibly match a question, data foundations and sources of truth shrink the space of plausible entities until there is a single governed answer. Against staleness, maintenance and validation processes keep everything current as the business changes. Against retrieval failure, where the agent doesn't find information that exists, skills make sure it reliably finds and correctly uses that answer. Anthropic calls this stack its main way of minimizing the three errors.